A game writer uses a browser dictation page that a friend built. The first few seconds come back as clean text, and everything afterward is blank or much weaker. The friend wonders whether the speech model is at fault, since auth and request flow look healthy.

The page sends microphone audio in chunks to Zoom Scribe. The Scribe troubleshooting guide ("Common Drift and Breaks") in the partner-built Zoom plugin of anthropics/knowledge-work-plugins describes this pattern: chunk 1 transcribes normally, while chunk 2 onward returns empty transcript text or much weaker results. The likely cause is that the browser emitted a valid first container chunk, but later `MediaRecorder` timeslice blobs were partial WebM/Opus clusters without fresh container headers.

The guide advises treating browser microphone pseudo-streaming as a file-container problem first, not a Scribe-language-model problem. Its preferred fix is to rotate the recorder per chunk.